**Summing `list_cost` across a workflow run's threads**

`list_cost` is a figure on session threads in Claude Managed Agents (beta), spelled `listCost` in the Java and PHP SDKs and `ListCost` in C# and Go. A client can add it up across the threads of one workflow run, the execution of a program that an agent writes to run many agents. The sum has two caveats compared with adding the token counts in `usage`. It leaves out session runtime, and each thread's figure is rounded separately before it is added.